**`CLAUDE_CODE_ENABLE_TELEMETRY` has lived in our project settings for ages. A colleague says Claude Code ignores it there now. Is she right?**

She is, for Claude Code v2.1.282 or later. Project settings (`.claude/settings.json`) and local settings (`.claude/settings.local.json`) can't use `env` to set the OpenTelemetry variables that turn telemetry on or choose what it captures:

* `CLAUDE_CODE_ENABLE_TELEMETRY`
* the enhanced telemetry beta pair `CLAUDE_CODE_ENHANCED_TELEMETRY_BETA` and `ENABLE_ENHANCED_TELEMETRY_BETA`
* `OTEL_LOG_USER_PROMPTS`, `OTEL_LOG_ASSISTANT_RESPONSES`, `OTEL_LOG_TOOL_CONTENT`, and `OTEL_LOG_TOOL_DETAILS`
* `OTEL_RESOURCE_INCLUDE_HOST`, which adds the machine's name and ID

Among these, only an off value such as `0` for `OTEL_LOG_USER_PROMPTS`, `OTEL_LOG_TOOL_CONTENT`, or `OTEL_LOG_TOOL_DETAILS` still applies from those files. `OTEL_LOG_ASSISTANT_RESPONSES` has no such exception. Set everything else in the shell, user settings, or managed settings.